# How to set up a named AWS profile for Claude Desktop on 3P with Amazon Bedrock

A named profile is a block of settings in the AWS config file. Claude Desktop on 3P (Claude Desktop running on third-party inference) can use one to reach Amazon Bedrock, which suits developers who already work with the AWS CLI.

1. Install AWS CLI v2 on every device.
2. Define the profile in the device's AWS config file. On macOS and Linux the file is `~/.aws/config`, and on Windows it is `%USERPROFILE%\.aws\config`. If you distribute it through device-management tooling, users don't have to run `aws configure sso`. A profile backed by IAM Identity Center takes this form:

```ini
[profile claude-desktop]
sso_session = corp
sso_account_id = 123456789012
sso_role_name = ClaudeDesktopAccess
region = us-west-2

[sso-session corp]
sso_start_url = https://d-xxxxxxxxxx.awsapps.com/start
sso_region = us-east-1
sso_registration_scopes = sso:account:access
```

3. In the managed configuration, set `inferenceBedrockProfile` to the name of the profile, which is `claude-desktop` above.
4. Only when the AWS configuration files live outside the default location, set `inferenceBedrockAwsDir` to the directory that holds them.

Once these steps are done, the app handles sign-in. A missing or expired IAM Identity Center token makes it prompt the user and then run `aws sso login --profile claude-desktop` on the user's behalf. The browser opens for IAM Identity Center sign-in, and the resulting token is cached under `~/.aws/sso/cache/`. If a silent refresh is possible, the app refreshes the token and shows no prompt. A user who prefers the terminal can run the same command there, since the app and the CLI share one token cache.